An insurance-quote product runs its agents as Claude Managed Agents on Amazon Bedrock. The infrastructure engineer already manages everything else in Terraform and wants those agents described there too.

The Anthropic Terraform provider (`anthropics/anthropic`, in beta) supports this with its own platform value, `bedrock`, together with a region and an account ID:

```hcl
provider "anthropic" {
  platform       = "bedrock"
  aws_region     = var.aws_region
  aws_account_id = var.aws_account_id
}
```

The two variables need declarations. `organization_id`, which the Claude API setup requires, is left out here. The value `bedrock` is distinct from `aws`, which targets Claude Platform on AWS and also takes `workspace_id`. Only the provider's Amazon Bedrock resource types can be used on `bedrock`, so the engineer checks every resource carried over from another configuration.